**Q: We already call Claude Fable 5.2 from our backend through Anthropic's Messages API. What do I change in the request to get the higher output speed?**

Set the `speed` parameter to `"fast"` on the Messages API request:

```
speed: "fast"
```

That setting turns on Fast mode, which Anthropic made available for Claude Fable 5.2 on November 9, 2026. Fast mode speeds up the model's output by as much as 2.5 times, and Anthropic says it is the same model with a faster setup, so quality doesn't change. Before you add the setting, budget for the Fast mode rates, which are $16 per million input tokens and $80 per million output tokens.